**I'm cleaning out old per-person caps in Claude Enterprise. Deleting them is harmless, since everyone falls back to some default anyway, yes?**

Only where a default exists. `DELETE /v1/organizations/spend_limits/{spend_limit_id}` in the Spend Limits API removes a per-user override, the limit pinned to one member, and returns that member to whatever they inherit from their group, seat tier or the organization-wide default. When none of those levels supplies a limit, the member ends up with unlimited spend. A cleanup can therefore remove someone's only cap. After each deletion, look at the member's row in `GET /v1/organizations/spend_limits/effective`, where an `amount` of `null` means unlimited. The delete call needs the `write:spend_limits` scope on your Enterprise Admin API key.